**Can I make a connector read-only for Claude Cowork, and would that cover everyone?**

Yes to both. Per tool connector controls, which Anthropic announced on April 9, 2026 for Claude Cowork deployments, let admins restrict which actions are available within each MCP connector, the integrations that link Claude to a team's other tools. Anthropic's own example was allowing read access while disabling write operations. These permissions apply org-wide, so a restriction holds across the organization, and they are configured from the admin console.